The admin at an engineering consultancy wants an app connection in Claude to go to Owners and Admins but not to ordinary Users. On the screen that asks who should get it, she can't find a separate checkbox for each.

This is how the Roles step of the Managed authorization setup works. That setup belongs to Enterprise-managed auth, which lets admins on Claude's Team and Enterprise plans authorize a connector centrally. The organization's built-in roles appear together as one option, "User, Admin, Owner, Primary owner," and are selected as a group. Custom roles are selected individually. To give the connector to a smaller set of people, she leaves the built-in group unchecked and selects only a custom role that covers them. Members on the built-in roles won't get the connector until that option is added.